**`prUrlTemplate` (Claude Code setting)**

`prUrlTemplate` is a string setting that redirects the pull request links Claude Code renders, in the footer badge and in tool-result summaries, from `github.com` to an internal code-review tool. It is unset by default and can go in any settings file. Claude Code fills five placeholders from the PR URL: `{host}`, `{owner}`, `{repo}`, `{number}`, and `{url}`.

```json
{
  "prUrlTemplate": "https://reviews.example.com/{owner}/{repo}/pull/{number}"
}
```

GitLab merge request links and PR numbers that Claude writes in messages are not rewritten.